A backend engineer has three jobs he would like Claude Code to work on at the same time: a database migration, a flaky test, and a dependency upgrade. His worry is forgetting which one has stalled on a question while he is busy with another. Agent view, released in the Claude Code CLI on May 11, 2026 as a research preview, is meant for this. From one screen he can run several Claude Code sessions in parallel, send them to the background, and see which of them need him. Anthropic describes its purpose as making it easier to run multiple sessions in parallel without losing track of them. He can open it with:

```
claude agents
```